Amara closed the second location of her pet grooming business, but her website still lists it. When the summary of her site mentions two shops, she feels awkward pointing out the error and wonders whether setup has gone wrong.

Nothing has. In Anthropic's Small Business plugin, the website-research reference for the onboarding skill smb-onboard tells Claude: "Treat a correction as expected, not a failure." The reason it gives is that sites go stale. Claude is told to show a draft of what it found instead of silently storing it, and the whole point of doing so is that an owner can catch one wrong detail in ten seconds. Amara only has to say that she now runs one shop, and the mistake is caught before anything is stored.